**Update Bundle Repositories and running sessions**

Update Bundle Repositories changes more than future sessions: the new repository lists also reach Claude Tag sessions that are already running, though not immediately. Removal has a further limit, because a running session keeps whatever it already copied from the repository that you took off the Bundle's list. The request is part of the Claude Tag API, which is in beta and available to Claude Enterprise organizations only.